**Questions and answers about Qonto and Claude**

*Who uses Qonto?*
More than 600,000 businesses in eight European markets use it for banking and bookkeeping, according to Anthropic's customer case study, which lists Qonto as a medium-sized financial services company in EMEA. They are solopreneurs, freelancers, newly created companies and small teams, mostly without a finance team.

*What did Qonto need from a model for its in-app agents?*
It needed accurate answers drawn from a customer's transaction data, calls to Qonto's systems to prepare a transfer or draft an invoice, and replies quick enough for an in-app conversation. The case study says Claude also stood out for its integration with Amazon Bedrock, from structured outputs and prompt caching to quota management.

*What has a customer achieved with the analyst agent?*
The analyst agent answers questions about transactions. Allison Pianpanya, Staff Product Marketing Manager for Qonto's AI Lab, said one user rebuilt four years of cash flow in a single conversation: "He identified tax credits, categorized grants, and got a detailed breakdown of his expenses without even opening a spreadsheet."

*How much do customers hand over to the agents?*
Qonto reported delegated transfers of up to €100,000, where final approval always stays with the customer by design, and a single batch that produced one customer's 500-plus monthly invoices. Pianpanya said the onboarding barrier "is disappearing entirely," since users never had to learn the platform first.

*Does the team behind the agents use Claude in its own work?*
Yes. The case study reports that the AI Lab's engineers work in Claude Code daily, while product and design teammates work mainly in Claude Cowork, along with Claude Design.